Concurrent `ant apply` runs are stopped by the `ant` CLI in just one case: the same user starts both, on the same machine, with the same lockfile. Outside those three conditions, nothing in the command prevents two applies of your Claude API resource files from overlapping. A CI pipeline has to allow only one apply at a time by its own means. In GitHub Actions, the job-level setting is:

```yaml
jobs:
  apply:
    concurrency: ant-apply # one apply at a time
```